**Q: My team is looking at the Bitrise MCP plugin for Claude, and we care mostly about CodePush deployments. Which tools deal with those, and is there anything for promoting or rolling back?**

Both promotion and rollback have their own tools. Bitrise MCP, the Claude marketplace plugin for managing mobile app delivery on Bitrise, lists these seven tools for CodePush deployments:

- `codepush_create_deployment`
- `codepush_get_deployment`
- `codepush_list_deployments`
- `codepush_update_deployment`
- `codepush_promote_deployment`
- `codepush_rollback_deployment`
- `codepush_delete_deployment`

The two you asked about are `codepush_promote_deployment` and `codepush_rollback_deployment`. The other five are named for creating, getting, listing, updating, and deleting. Every name starts with the prefix `codepush_`, and only the listing tool uses the plural "deployments".